An agent that reads an error where you expected tool output may have received a reply that was too big. On a self-hosted Claude Managed Agents server, this is what happens once a response from a Model Context Protocol (MCP) server goes past 8 MiB: the tool's result is not delivered, and an error is what the model sees. The cause is the server's refusal of MCP responses above that size.